The law-student `customize` skill, from Anthropic's claude-for-legal repository, describes the effects of two profile edits. Moving the learning style from Socratic to summary-first changes `/socratic-drill`: instead of asking the student to answer first, it presents the rule and an example, then quizzes on application. Adding a bar subject changes `/bar-prep-questions`, which includes the subject in rotation and weights it higher if the student marks it weak.